**Setting project and workspace in Rust, C# and Java on Anthropic-managed Google Cloud**

When the Google Cloud project or Anthropic workspace should come from code instead of environment variables, the beta clients for Claude Models on Google Cloud (Anthropic managed) let explicit values take priority. In Rust, the calls are `.project()` and `.workspace_id()`, chained on `google_cloud::ClientBuilder::from_env()`. For C#, `GoogleCloudClientOptions` carries `Project` and `WorkspaceId`. Java developers chain `.project()` and `.workspaceId()` after `GoogleCloudBackend.builder().fromEnv()`.

```rust
google_cloud::ClientBuilder::from_env()
    .project("my-project")
    .workspace_id("wrkspc_...")
```